After a Claude API Message Batch reaches `processingStatus === 'ended'`, the next step is reading what each request produced. PHP code does this with an ordinary `foreach` loop that handles one result entry at a time. What the loop iterates over comes from the PHP SDK call `$client->messages->batches->resultsStream($batch->id)`.

```php
foreach ($client->messages->batches->resultsStream($batch->id) as $entry) {
    if ($entry->result->type === 'succeeded') {
        echo $entry->customID, ': ', $entry->result->message->stopReason, "\n";
    }
}
```